**Am I right that the script Claude writes in Claude Code's Code Mode can only fire off independent calls to built-in tools?**

No, that is mistaken on both counts. Code Mode is the experimental opt-in in Claude Code where Claude writes JavaScript to call tools, and that JavaScript can call MCP tools too. The calls don't have to be independent either, because the code can take the result of one call and use it in the next. When it finishes, the code can return only the part that Claude needs to read. That last ability is how Code Mode trims tool output: the code selects from the results, and Claude reads the selection.